Dispatchers at a roadside-assistance company rely on a tool that turns panicked phone notes into clean job cards using Claude Opus 4.8. A newly hired developer is asked why this tool should fare better than ordinary traffic when the Claude API is busy, and whether a partner firm can have the same treatment.

The company holds a capacity commitment for Priority Tier, one of Anthropic's three service tiers. The API prioritizes Priority Tier requests over all other requests, which helps minimize "server overloaded" errors, even during peak times. It reduces those errors without promising that none occur.

The partner firm's answer depends on its contracts. Priority Tier is available only to organizations with an existing commitment, and only through the contract end date. Service tiers are legacy and new commitments are not sold, so a firm needing guaranteed capacity contacts Anthropic sales.